**Will interrupting the agent kill my dev server?**

*The agent launched it with `&` from a script's `bash` call. This is Claude Managed Agents in a cloud environment, with async tools.*

Not necessarily. With async tools (beta, header `managed-agents-2026-04-01`), a process that a call leaves in the background can outlive both an interrupt and the call's timeout.

It also has no effect on status: a background process doesn't keep the thread `running`, so the thread can go idle while your server is still up. Its survival isn't assured either. The process can stop when the sandbox gets no calls for a few minutes, and this can occur even while a script is still open.